**Can a task's dependencies or owner change after creation?**

*In the Python Agent SDK, I figured that once a task exists, only its status can change. How does Claude say that one task has to wait for another?*

Much more than status can change. `TaskUpdate` patches the task identified by `taskId`, its only required input. Optional fields are `status`, `subject`, `description`, `activeForm`, `owner`, `metadata`, and two lists of task IDs for dependencies. `addBlocks` names tasks that this one now blocks, while `addBlockedBy` names tasks that now block this one.

```python
{"taskId": "2", "addBlockedBy": ["1"]}
```

That input marks task 2 as blocked by task 1. From Claude Code v2.1.268, the tool needs opting in except on Claude Opus 4.7, Sonnet 4.6, Haiku 4.5, and earlier models.